# Code review: Claude Code audit telemetry for an Amazon Bedrock team

**Goal stated by the author:** see which commands Claude Code ran, which files it touched, who was responsible, and what managed settings each machine had. The plan groups events by `user.id` and uses this environment:

```bash
export CLAUDE_CODE_ENABLE_TELEMETRY=1
export OTEL_LOGS_EXPORTER=otlp
export OTEL_EXPORTER_OTLP_PROTOCOL=grpc
export OTEL_EXPORTER_OTLP_ENDPOINT=http://localhost:4317
```

**Comment 1: `user.id` won't name a person.** On Amazon Bedrock it identifies just the installation, and the same holds for direct API keys, Google Cloud's Agent Platform, and Microsoft Foundry. Claude apps gateway sessions signed in with `/login` are the case that includes user identity already. Please set `OTEL_RESOURCE_ATTRIBUTES` in the managed settings file, with a value for each user, and put any team attributes in that value too. This one adds an email address and directory ID to each event:

```json
{
  "env": {
    "OTEL_RESOURCE_ATTRIBUTES": "enduser.id=jdoe@example.com,enduser.directory_id=S-1-5-21-..."
  }
}
```

**Comment 2: command and file detail is missing.** Add `OTEL_LOG_TOOL_DETAILS=1`. Executed calls are in `tool_result`, and rejected Bash commands are in `tool_decision`. Read `tool_parameters` on either event, but expect `tool_input` on `tool_result` alone.

**Comment 3: settings visibility.** The `managed_settings_resolved` event reports a machine's managed settings sources, the health of its policy helper, and the reason it refused to start, through `managed_settings.trigger`, `managed_settings.sources`, `managed_settings.source_behavior`, `managed_settings.helper.state`, and `error.type`. To get `managed_settings.settings` and `managed_settings.resolved_sha256` as well, add `OTEL_LOG_MANAGED_SETTINGS=1`.